`"updates"` and `"summarized"` are the two thinking `display` values that bring progress updates back into view on Claude Sonnet 5.6. Progress updates are what the model writes between tool calls, and default `thinking` blocks hide them. Set one of the values in the Messages API thinking configuration; `"updates"` needs the `thinking-display-updates-2026-08-18` beta header.

```json
"thinking": { "type": "adaptive", "display": "updates" }
```

Then render `text` blocks and non-empty `thinking` blocks in the order that they arrive. The prompt can also ask the model for progress updates.